Exam scores per subject are what a school's Java grading tool wants Claude to read out of teachers' notes. The developer models them as a `Map` field, and a validation error appears.

Structured outputs in the Claude Java SDK turn a class into a JSON schema, and every class must contribute at least one property. The validation error occurs when nothing can produce one, as in these cases:

- The class has no fields or getter methods.
- Every `public` member carries `@JsonIgnore`.
- Every non-`public` member lacks `@JsonProperty`.
- A field has a `Map` type, which produces an empty `"properties"` field.

The grading tool hit the last case. When the subjects are known in advance, named `public` fields give the schema real properties:

```java
static class Scores {
    public int math;
    public int history;
}
```